**The `result` and `tool_use_id` fields of `user.tool_confirmation`**

In Claude Managed Agents, `user.tool_confirmation` is the client event that settles a tool call waiting for approval. Its `result` is `"allow"` or `"deny"`. Its `tool_use_id` identifies the call by the event ID of the `agent.tool_use`, `agent.mcp_tool_use` or `agent.custom_tool_use` event that triggered the pause. That ID begins with `sevt_`; a `toolu_` ID is not the value to send. A deny can also carry a `deny_message`.

```json
{ "type": "user.tool_confirmation", "tool_use_id": "sevt_abc123", "result": "allow" }
{ "type": "user.tool_confirmation", "tool_use_id": "sevt_def456", "result": "deny", "deny_message": "Read .env.example instead" }
```